**My SHA-256 check on connector text keeps failing for long entries but passes for short ones. Any idea?**

The long ones are probably truncated. In Compliance API remote session transcripts (Claude Enterprise), each `[Text from file ...]` entry is cut at 10,000 bytes by default, and the check needs an untruncated entry. Refetch with `tool_result_max_bytes=-1` to get more. Chat messages use `tool_result_max_chars` instead, with a default of 10,000 characters.

Then hash only the UTF-8 text after the entry's first line, and compare it with the hash in the `sha256:<hash>:<path>` reference in the `tool_use` block's `input`.

The check matters because a tool can return text that looks like an entry. It applies to text sent to a connector; saved connector results have no hash.